Recipients of a shared Claude Code session see the display name of the person who shared it. Subscribers on Max, Ultra and Pro plans can hide that name, and they can also require repository access for the cloud sessions they share. Both changes are made on claude.ai by opening **Settings > Privacy** and clicking **Manage** beside **Shared Code sessions**, then turning off **Show your name** or turning on **Require repository access to view your shared sessions**.